Two clients watch the same Claude Managed Agents (beta) session. One sees the assistant's text appear piece by piece, and the other sees only finished messages. This happens when only one of them asked for live previews, since the request belongs to the individual stream connection and not to the session. Incremental text is delivered to the connection that asked, and stops when that connection closes. Session-level streams and thread streams both behave this way. Each connection that wants previews must carry its own `event_deltas[]` query parameter.